Video in Aisha's language-tutoring app crawls along. Her WinForms code builds every frame one pixel at a time with SetPixel, and she also plans a WPF version that must update the screen from the right thread.

The video-sdk/windows skill in the partner-built Zoom plugin, which covers the Zoom Video SDK for Windows, speaks to both points in its C++/CLI wrapper patterns. It says `LockBits` is 100x faster than SetPixel for image manipulation, which matters in WinForms because that integration converts YUV frames to Bitmap images. For thread marshaling, meaning handing work over to the thread that owns the interface, it says WinForms uses InvokeRequired and WPF uses the Dispatcher. Aisha replaces SetPixel with `LockBits`, uses InvokeRequired in her current app, and plans on the Dispatcher for the WPF version. The patterns appear in `examples/dotnet-winforms/README.md`.